Employees using an HR assistant ask question after question about one benefits handbook, and the same PDF accompanies each request to the Claude Messages API. Prompt caching is the feature for improving performance on such repeated queries. To cache the PDF, add `"cache_control": {"type": "ephemeral"}` to the `document` block, at the same level as `type` and `source` and not inside `source`. The question goes in a `text` block afterward. In Python:

```python
import anthropic
import base64

with open("handbook.pdf", "rb") as f:
    pdf_data = base64.standard_b64encode(f.read()).decode("utf-8")

client = anthropic.Anthropic()
message = client.messages.create(
    model="claude-opus-5-6",
    max_tokens=1024,
    messages=[{
        "role": "user",
        "content": [
            {
                "type": "document",
                "source": {
                    "type": "base64",
                    "media_type": "application/pdf",
                    "data": pdf_data,
                },
                "cache_control": {"type": "ephemeral"},
            },
            {"type": "text", "text": "How many vacation days do new hires get?"},
        ],
    }],
)
print(message.content)
```